**Q: We'd like to put our Anthropic workspaces under Terraform. I assumed Anthropic's provider was a stable release, so our configs won't need rework later. Is that right?**

No. The Anthropic Terraform provider is in public beta, and Anthropic describes it as beta pre-release software. It is provided under your agreement with Anthropic, such as the Commercial Terms of Service, and under the Beta Services section of the Service Specific Terms. Anthropic warns that, as development continues, there may be breaking changes that require updates to your configuration.

Feedback goes through GitHub. Anthropic asks for suggestions, bug reports, feature requests, and general thoughts as issues filed in the `anthropics/terraform-provider-anthropic` repository.